The session token in Anthropic's openshell-policy quickstart is readable by the agent it belongs to, and the agent's shell can use the six routes in the base policy. Four of those routes are pinned to the agent's own Claude Managed Agents session. The remaining two, the work item routes, are pinned only to the environment. On those two it is the API's check of the token, not the OpenShell policy, that keeps the agent from another session.